**Naming each technology before Claude Code builds**

Raw SQL queries on PostgreSQL with no ORM, Jest with supertest for testing the API, and an OpenAPI/Swagger specification for documentation are choices spelled out in advance. So are Node.js v18+ with Express.js, JWT tokens that support refresh tokens, input validation and sanitization, and three security measures: rate limiting, password hashing with bcrypt, and CORS. Together they form the "Tech stack" list of the well-structured REST API prompt example in Anthropic's guide "Scaling agentic coding across your organization".